`setup renew-cert --renew-before=720h` is the schedule-friendly way to renew the server certificate of an MCP tunnel on Claude Platform (research preview). The command exits without issuing anything as long as the current certificate has more than 720 hours, or 30 days, of validity left. Leaving the flag off keeps its default of `0`, which means a new certificate on every run. With Docker Compose, where `--output` is required because the command runs outside a Kubernetes pod:

```bash
docker compose run --rm setup renew-cert --output=dir:/path --renew-before=720h
```